The stakeholder-summary skill in the commercial-legal plugin of Anthropic's claude-for-legal repository includes a table of what different audiences want from a contract summary. According to that table, procurement cares about price, renewal mechanics and approval routing, and does not care about liability cap structure. A department head, meaning the budget owner, cares whether their team can use the product, what happens if it breaks, and cost, but not about indemnity scope.